A doctoral candidate wants to discover a kind of gut cell that nobody has described. His adviser points out that the cell may simply not exist. He doesn't want to give up the field, only the gamble.

"Reframe the Question" is the relevant mitigation strategy in the risk assessment skill of Anthropic's Bio-Research plugin. It asks whether the project's scope can be adjusted to reduce critical assumptions while maintaining impact.

The skill's example, which it attributes to a lecture, is close to his situation. The original project is to identify new enteroendocrine cell types, which is high risk because they may not exist. The reframed project is to better characterize known but incompletely understood cell types, which is lower risk. The new wording removes the assumption that undiscovered types are there to find. In the skill's worked example, this reframing reduces a risk score from 5 to 3 on its 1-5 scale.